To give one swap inflow a new fiat value in TRES Finance, a caller supplies the subtransaction's ID, the new amount as a string rather than a number, and a currency. The amount is typed `String!`, the ID `ID!` and the currency `String`. The call asks for `subTransaction { id fiatValue isManualFiatValue }` in return. This is the `setManualFiatValue` mutation, which the tres-asc845-swap-reprice-skill for Claude Code runs only with explicit user confirmation.

```graphql
mutation SetManualFiatValue($id: ID!, $newFiatValue: String!, $currency: String) {
  setManualFiatValue(id: $id, newFiatValue: $newFiatValue, currency: $currency) {
    subTransaction {
      id
      fiatValue
      isManualFiatValue
    }
  }
}
```